**Giving repeated Slack questions the team's settled answer**

If the same questions keep arriving in a request channel, Claude Tag would otherwise work out a reply from the channel's history on each occasion. A team can hand over its settled answers instead, sorted into requests with a standard reply, requests that go to an owner, and requests the team handles personally. Any form the team already works in is fine, a Google Doc for example. That document of standing answers is called a runbook.